Aisha, a sales consultant who works from trains and airports, has a laptop comparison in which one model leads on paper. She doubts the advertised battery hours and wants to know what owners think before paying.

Claude in Chrome, the browser extension for paid plan subscribers, can take a product comparison beyond the spec sheet. As a follow-up, it can scan buyer reviews and summarize common praise and complaints. It can also pull real-world battery tests from reviews, which is useful because manufacturer claims are often optimistic.

In the conversation where Claude built the comparison, Aisha writes: "The MacBook looks like the best specs, but what are people saying about it? Can you check reviews and tell me if there are any common complaints I should know about?" She can then ask for real-world battery tests as well.